**Fields of a work item in the List Work Items example response**

List Work Items, the Claude API's beta endpoint at `GET /v1/environments/{environment_id}/work`, returns its work items in a `data` array. In the example 200 response, a work item has thirteen fields: `id`, `acknowledged_at`, `created_at`, `data`, `environment_id`, `latest_heartbeat_at`, `metadata`, `secret`, `started_at`, `state`, `stop_requested_at`, `stopped_at` and `type`. The item's own `data` field is nested inside the item and is separate from the response's top-level `data` array.